**Making context carry between Cowork tasks**

Someone who wants Claude Cowork to know their situation at the start of each new task should set that context up on purpose. Two features do this dependably. For background that belongs in all Cowork sessions, the user writes global instructions. For knowledge about a particular piece of ongoing work, the user creates a project, in which Claude accumulates memory by itself from the conversations that take place there. The usual order is to write the global instructions first and create projects later, as repeating work surfaces.